**Q: I run a small nonprofit and my sister teaches grade school. Does Claude Academy tailor its AI fluency material to people like us?**

Yes. The group "AI Fluency, for your world" has nine audience-specific courses:

- For builders: 9 lessons
- For creative work: 8 lessons
- For educators: 4 lessons
- For pK–12 educators: 10 lessons
- For pK–12 Train the Trainer: 4 lessons
- For facilitators: 7 lessons
- For nonprofits: 9 lessons
- For small businesses: 8 lessons
- For students: 5 lessons

The nonprofits course matches your role, and the pK–12 educators course matches your sister's. Every course in this Claude Academy group lists 1 quiz, with one exception: pK–12 Train the Trainer lists none.